Where is the actual conversation? A developer at a construction firm fetched one employee's desktop Cowork session by its ID for an archive viewer and received timestamps, a user and a product name, with no prompts or replies.

That is the expected output of the retrieve call. The Compliance API, available to Claude Enterprise organizations, splits local sessions (those run on users' machines) across three endpoints:

- `GET /v1/compliance/apps/sessions/local` lists session metadata.
- `GET /v1/compliance/apps/sessions/local/{session_id}` returns metadata for one session.
- `GET /v1/compliance/apps/sessions/local/{session_id}/messages` returns that session's transcript.

The viewer needs the third path, with the session's `id` in place of `{session_id}`. The transcript contains user prompts, assistant responses, and tool calls with their results. One permission covers all three endpoints: the Compliance Access Key must carry the `read:compliance_user_data` scope.